**What the single-agent-loop-kit audit looks for in a prompt**

The audit step of Anthropic's single-agent-loop-kit, a starter kit for moving a router and its subagents toward one agent loop, gives Claude four things to note in each prompt:

1. Rules that are really hard limits.
2. Persona and tone instructions.
3. Instructions about other agents, such as "ask the router to call X first".
4. Rules that different teams added to the router prompt, and any of those that contradict each other.

The notes are kept in the "Prompt notes" section of the plan for use when subagents are folded into the main agent.